Consider a few hundred Claude requests that all start with the same long style guide and differ only in the article that follows. Before submitting them together, the guide should be written to the cache. One request from the set does this: it includes the style guide as the shared prefix and a 1-hour cache block, and it goes out alone in its own batch. That priming batch is the first step in the most cost-effective use of 1-hour prompt caching with the Message Batches API.